**Host managed settings can cancel read-only folder rules**

Read-only folder rules from Claude Desktop, and their sandbox settings, can be disregarded by Claude Code on a Linux or macOS SSH host that carries its own managed settings. From Claude Desktop 18.19841.0, the `mode` of an `allowedWorkspaceFolders` entry then covers just Claude's file tools. To have Claude Code honor the rules, the host's managed settings must set `parentSettingsBehavior` to `"merge"`. Merging doesn't override the host where values differ: shell commands stay outside the sandbox if the host has `sandbox.enabled` as `false`.